# Organization Rate Limits in the Claude API

The organization Rate Limits reference for the Claude API describes an operation called List Organization Rate Limits. It returns a list of the Messages API rate limits for your organization, and it is called with an HTTP GET request:

```
GET /v1/organizations/rate_limits
```

Two details of that scope are worth keeping in mind. The limits it lists are those for the Messages API, and they are the limits of your organization.

The same reference defines an object named `OrganizationRateLimitValue`, which pairs one kind of limiter with the number configured for it. It has two fields:

```
OrganizationRateLimitValue object
  type: string
  value: number
```

The first field, `type`, is a string that names the limiter type. A limiter type identifies which limit is being described. The reference gives `requests_per_minute` and `input_tokens_per_minute_cache_aware` as examples, and it presents them as examples only, so they should not be read as a complete list of the strings that `type` can hold.

The second field, `value`, is a number. It holds the configured limit value for the limiter type named in the same object. The two fields are read together: a `value` beside `requests_per_minute` is the configured limit for that limiter, while a `value` beside `input_tokens_per_minute_cache_aware` is the configured limit for a different one.

The reference also lists a separate object with a similar name, `OrganizationRateLimit`. The two-field shape described here belongs to `OrganizationRateLimitValue`.